**How to keep agent memory tidy in Claude Managed Agents**

Claude Managed Agents runs Claude as an autonomous agent in sessions. An agent's memory store can accumulate repeated or outdated entries over many sessions. These steps cover setting up memory and reorganizing it.

1. **Send the standard beta header.** Memory has been in beta since April 23, 2026 under `managed-agents-2026-04-01`. That same value covers multiagent orchestration and Outcomes, which reached beta on May 6, 2026.

2. **Review what the agent has been doing.** Filters help you find relevant history. Sessions can be filtered by their status. Events accept a filter on type and another on creation time, which lets you look at, say, only last week's activity.

3. **Request access to Dreams.** Dreams is the feature that reorganizes memory. It has been a research preview since May 6, 2026, and you ask to try it through the form at https://claude.com/form/claude-managed-agents.

4. **Add the Dreams header.** Calls to dream endpoints need `dreaming-2026-04-21`, a separate value from the standard Managed Agents header.

5. **Run a dream.** It reads your current memory store together with transcripts from earlier sessions. The product is an output memory store in which duplicates have been merged, stale entries have been swapped for current ones, and new insights have been brought to the surface.

If the agent's sessions also depend on OAuth credentials held in a vault (the Managed Agents credential store), check their type. Background refresh has been supported since May 6, 2026 for credentials of type `mcp_oauth`.